Tomasz, a freelance developer, has spent months arranging his API calls into folders, with separate environments for each client project. He would like Claude's help with them, but first he wants to know whether that work will be pulled into some new format or moved off his laptop.

The listing for the Bruno plugin in the Claude marketplace answers him directly: "Requests, folders, and environments stay as plain files on your machine." The plugin lets him discover, inspect, edit, and run his Bruno API collections from Claude, and the three building blocks of those collections remain where they already live. His saved requests are still plain files on his laptop, his folder layout is still plain files, and so are his environments. Tomasz can add the plugin from its marketplace page using "Add to Claude."